Sixty seconds is the default timeout when a Claude Code hook is tested with the plugin-dev toolkit's test script, and `-t N` (long form `--timeout N`) changes it. Detailed execution information comes from `-v` or `--verbose`. When no test input exists yet, `--create-sample <event-type>` generates some. These three options belong to `test-hook.sh` in the hook-development skill. The first command below writes sample input for the `PreToolUse` event, and the second runs a verbose test with a 30-second timeout:

```bash
./test-hook.sh --create-sample PreToolUse > test-input.json
./test-hook.sh -v -t 30 my-hook.sh test-input.json
```